Chiara has inherited a law office's device profiles from an administrator who left. The profile that connects Claude Desktop to the office's LLM gateway includes `inferenceGatewayAuthScheme: "sso"`, and she is about to copy it into a profile for new hires.

That setting is deprecated. To have users sign in to the gateway with their work accounts, Chiara sets `inferenceCredentialKind: "interactive"` instead. Claude Desktop's configuration changelog says which app versions read the deprecated value, so she can compare it with the versions installed in the office.

She also checks that the new profile supplies `inferenceGatewayOidc`, the single key whose JSON string holds the identity provider's details, such as the issuer and client ID. Without it, `interactive` selects a different mode, where the gateway itself acts as the authorization server.